**Missing fonts, compressed images and layout differences in co-browsing**

CORS restrictions can keep fonts and images from another origin from rendering in a co-browsing session. An image at high resolution may arrive compressed, and when screen sizes differ, CSS media queries may produce different results. These possible effects make up the known rendering limits of the Zoom Cobrowse SDK, as given by the `zoom-cobrowse-sdk` skill of the Zoom plugin for Claude in anthropics/knowledge-work-plugins.